The Amazon Selling Partner plugin, which connects an Amazon Seller Central account to Claude and is currently in beta, shows six skills under "What's included" on its Claude marketplace page. They are `fba-inbound-management`, `finance-month-end-closer`, `invite-secondary-users`, `listing-buyability`, `listing-compliance` and `listing-issues`. Three of the six concern product listings, while the other three cover inbound shipments, month-end finances and invitations to secondary users.